# The path of one work item, from queue to exit

In Claude Managed Agents (beta on the Claude API and Claude Platform on AWS), a `self_hosted` environment has a queue of work items, and each item represents a session. This passage follows one item through a setup that gives every session its own sandbox.

**Claim.** The `ant` CLI command `ant beta:worker poll` takes the item off the queue. Left to its default, the poller would run the session in its own process. Here it was started with `--on-work` and a script, so it calls that script for the item and runs no tools itself.

**Handoff.** The script receives the work item as JSON on standard input, along with four environment variables. `ANTHROPIC_WORK_ID` names the claimed item and `ANTHROPIC_SESSION_ID` names the session behind it. `ANTHROPIC_ENVIRONMENT_ID` and `ANTHROPIC_ENVIRONMENT_KEY` are passed along from the worker host. The item's secret for its session, `ANTHROPIC_WORK_SECRET`, is absent from this list: the poller does not set it, and forwarding it is your job.

**Execution.** The script starts a sandbox whose entrypoint is `ant beta:worker run`. That command serves the single session that was already claimed.

**Exit.** One way the process ends is through idleness. After the session has been idle for the `--max-idle` duration, 60 seconds by default, `ant beta:worker run` exits. Time spent idle with a `requires_action` stop reason is excluded from that clock, and a value of `0` switches the timeout off. The flag must be given to `ant beta:worker run`, because a poller with an `--on-work` script ignores it. In the in-process arrangement, the same timeout makes `ant beta:worker poll` move on to the next work item.